Telemetry, in a Claude cost-reduction search, means three per-case measurements: realized thinking tokens, output tokens and tool rounds. These are the signals worth trusting when a model × effort cell (one Claude model at one effort setting) has been through the eval only once. Small differences in eval score from that same run do not deserve equal trust, since a single pass can swing several points on sampling alone.